An insurance startup already summarizes claim notes with Claude in Amazon Bedrock (`bedrock-mantle`), using a bearer token and a model ID stored in its config. A developer adding an agent to triage claims reuses that client and config, and the agent calls don't work.

Claude Managed Agents on Amazon Bedrock (beta) goes through a different SDK client from the `bedrock-mantle` one. Neither the bearer tokens nor the model IDs from `bedrock-mantle` work with it.

Three changes fix the setup. In Python, she switches to the right client:

```python
from anthropic import AnthropicBedrock

client = AnthropicBedrock()
```

She unsets `AWS_BEARER_TOKEN_BEDROCK`, which makes the client sign requests with her AWS credentials. Finally, she sets the agent's `model` to an inference profile ID, for example `us.anthropic.claude-sonnet-5-5` in a US region.